The current Claude tokenizer was introduced with Claude Opus 4.7. On it, 1M tokens corresponds to roughly 555k words, or about 2.5M Unicode characters. Models that came before this tokenizer fit about 750k words in 1M tokens, and a 200k-token context window is roughly 150k words. All of these conversions are approximations for sizing text against a context window.